**Q: Steps to get the Claude Agent SDK AskUserQuestion HTML previews demo running locally?**

With Node.js 18+ installed, work from the `ask-user-question-previews` folder of anthropics/claude-agent-sdk-demos:

```bash
npm install
cp .env.example .env
npm run dev
```

After the `cp` command, open `.env` and replace the placeholder with your Anthropic API key before starting the server. If you have already run `claude login`, skip the `.env` step, because the CLI's stored credentials are used automatically.

Once the dev server is up, open http://localhost:5173. The prompt field already holds a branding assistant scenario, so just click **Run**. Expect a short wait while previews are generated, since each is a full HTML fragment; the status line shows progress in the meantime.